Ravi inherited a Go codebase for a marketing agency, and its configuration names several older Claude models. Before planning next quarter's work, he wants to know which of them the client library has flagged as on the way out, and since when.

The Anthropic Go SDK (anthropic-sdk-go) made two such changes in spring 2026. Version 1.36.0, released on 2026-04-14, marked Claude Sonnet 4 and Claude Opus 4 as deprecated. Version 1.47.0, released on 2026-06-05, marked Claude Opus 4.1 as deprecated.

A project pinned between 1.36.0 and 1.46.0 has the first pair of deprecation marks but not the one for Claude Opus 4.1. Ravi should search his code for all three models and plan replacements. He should also note that 1.47.0 began requiring Go 1.24, in case he upgrades that far.